**Turning on Claude Code spell checking for a whole organization**

An organization can enable prompt-input spell checking in Claude Code for all the people who get its settings, with no option for individuals to disable it. The feature marks misspelled words as they type and relies on aspell, hunspell, or ispell on the `PATH`. The way to enforce it is to add the `spellcheck` setting to one of the organization's managed settings sources:

```json
{
  "spellcheck": { "enabled": true }
}
```